**A missing `source_ref` blocks the row**

`source_ref` is a required string on each row of the claude-for-manufacturing plugin's variant manifest, recording where that row's values came from. In the variant manifest contract's missing-behavior table, its absence is the one situation that blocks; no other entry in the table does. The `trade-study-report` skill blocks that row, because every score must cite its source and an unsourced property cannot be scored.

```yaml
source_ref: "design-space-explore/2026-09-08/TS-2026-014"
```